**I'm following the research agent walkthrough in Anthropic's "Skills explained" guide using Claude.ai. The subagent step applies to me too, right? What does a definition look like?**

No. The March 5, 2026 guide marks the step that configures specialized subagents as "Claude Code/SDK only." Subagents are self-contained agents with their own context and tool permissions. Each sample definition lists a name, a description of what the subagent does and when to use it, and a tools list. A `---` separator follows, and after it come the role instructions. The market-researcher sample begins like this:

```
name: market-researcher
description: Research market trends, industry reports, and competitive landscape data. Use proactively for competitive analysis.
tools: Read, Grep, Web-search
---
You are a market research analyst specializing in competitive intelligence.
```